Claude for PowerPoint can ask clarifying questions before it builds a new slide. The trigger is a line in the request telling Claude to ask questions as needed. Rather than generating the slide immediately, Claude then reads the existing content, considers what is missing, and asks about it. In a fintech deck, the questions covered which AI-native players to feature and how technical the slide should be relative to the rest of the deck. After the user answers, Claude generates the slide with those answers already factored in.